How does a Claude Managed Agents agent find out that persistent memory is available in its container? No hand-written prompt text is needed for that. Once a memory store (public beta; text documents kept across sessions) is attached through the session's `resources[]`, the platform tells the agent four things about it: the name, the mount path, the session's `instructions` for the store, and the access level. That information arrives as a brief description of each mount, added automatically to the system prompt.